**Setup token cleanup and the CA check**

Setup token cleanup follows a passing setup on a Claude Enterprise MCP tunnel. Finish any install or procedure that setup interrupted. Next, an Owner (Owner or Primary Owner) revokes each setup token obtained for this install under **Setup tokens**, unless it's already revoked, and Helm users delete any `tunnel-setup` Secret. Check the tunnel's certificate authorities (CAs) now, unless setup added a CA or the current procedure goes on to serve a new certificate. In those cases, check after that certificate is served. Research preview tunnels need release 3.0.0 or later.